# Lesson: from a Cloud KMS resource name to a labeled CMEK key

Customer-managed encryption keys (CMEK) let Claude protect data with a key that you hold in Google Cloud KMS. If that key already exists, one string supplies most of what you need to prepare it: the key's full resource name.

```text
projects/<your-project-id>/locations/<region>/keyRings/<your-keyring-name>/cryptoKeys/<your-key-name>
```

Its four variable segments are the project ID, the location, the key ring name and the key name. Each one fills a slot in the command that labels the key:

```bash
gcloud kms keys update <your-key-name> \
  --project=<your-project-id> \
  --location=<region> \
  --keyring=<your-keyring-name> \
  --update-labels=anthropic-org-<ORGANIZATION_UUID>=true
```

Only `<ORGANIZATION_UUID>` comes from elsewhere. It is your Anthropic organization ID, the UUID without the `org_` prefix, and it must be lowercase. The resulting label, `anthropic-org-<ORGANIZATION_UUID>` set to `true`, is called the organization label, and verification fails for a key that lacks it. Labels that the key carried before the command ran are kept.

With the label in place, there is nothing to create. The next job in Google Cloud is granting Anthropic's service account access to the key.

The resource name returns once more when you register the key in Claude. On Claude Platform and on Claude Enterprise alike, the add-key dialog box displays an **Organization label**. Check that your key has that label, paste the full resource name into **Key resource name**, and click **Add**. On Claude Enterprise, adding the key can't be undone.

**Exercise.** Fill in the command for `projects/acme-prod/locations/us-east5/keyRings/shared-ring/cryptoKeys/claude-key`.

**Answer.** The key name is `claude-key`, and the flags are `--project=acme-prod`, `--location=us-east5` and `--keyring=shared-ring`.